A dashboard that lists Claude Managed Agents sessions can offer a "back" button as well as a "next" button. The response from `GET /v1/sessions` includes two cursors, which are values that mark a position in the list. One of them, `next_page`, points forward. To step back one page, the client takes the other cursor, `prev_page`, and sends it in the `page` parameter.